**Greenfield project vs. legacy integration: which one gets async tools?**

*Two Claude Managed Agents projects here: a brand-new service, and a client that has been in production for a while. Enable async tools on both?*

Enable them on the new one, and leave the existing client as it is. Async tools let the agent keep working while tool calls run, and they suit new sessions and new deployments. They also change how a client must answer tool calls, which is why they should stay off when the client already exists.

Even for the new service, check a few conditions first. Leave async tools off on Amazon Bedrock, on a model that doesn't support them, and on a self-hosted Claude Managed Agents server. They should also stay off when the user declines them or when all work must stop while a person decides.